Streaming messages and Fine-grained tool streaming are Claude API pages whose notes on strict tool inputs have a narrower scope than their titles suggest. A strict tool is one defined with `strict: true`. What these two pages note about the inputs of such tools covers models later than Claude 5.5 only. It is not a description of Claude Mythos Preview or of any model with a version number of 5.5 or lower, such as Claude Sonnet 5.